PTC stands for Programmatic Tool Calling, and on Claude Platform it means that a script runs and tools are invoked from code. Understanding it involves its setup, its script execution model, and the way tool invocation from code works. Whether to adopt PTC is also a question of when it pays, so it is a choice to weigh for a given workload.